Generated starter code has burned Rafael before, when it looked complete and failed on first use. As a backend engineer evaluating a new way to start Claude agent projects, he wants to know whether anything checks the result.

With the Agent SDK Development Plugin's `/new-sdk-app` command, checking is part of creating a Claude Agent SDK application. Once the project is scaffolded, the command runs type checking if the language is TypeScript, or syntax validation if it is Python. It then automatically verifies the setup with the matching verifier agent, an agent that inspects the application for correct setup and best practices. A TypeScript project goes to `agent-sdk-verifier-ts`, and a Python project goes to `agent-sdk-verifier-py`. Rafael does not have to request this first verification, because it follows project creation on its own.